**Printing a per-turn token line in Python**

To end each turn of a Claude API agent with a line such as `Turn: 733 output tokens, 148 for thinking` (from one run on Claude Opus 5.5), keep running totals across the turn's requests.

```python
output = thinking = 0

# after every request in the tool loop
output += response.usage.output_tokens
if details := response.usage.output_tokens_details:
    thinking += details.thinking_tokens

# once the loop ends
print(f"Turn: {output} output tokens, {thinking} for thinking")
```

The `if` skips any response whose details are missing. The two Python SDK fields in play are `output_tokens` and `output_tokens_details.thinking_tokens`.